"Blocked by CORS policy" appears when Zoom Meeting SDK Web resources are blocked. The troubleshooting guide in the partner-built Zoom plugin (anthropics/knowledge-work-plugins) gives two solutions. One is to use helper.html by passing its path to `ZoomMtg.init()`. The other is to configure a Content-Security-Policy (CSP) header that allows Zoom's domains in `script-src` and `connect-src`.

```javascript
ZoomMtg.init({
  helper: './helper.html',
  // ...
});
```

```
Content-Security-Policy: 
  script-src 'self' 'unsafe-inline' 'unsafe-eval' https://zoom.us *.zoom.us blob:;
  connect-src 'self' https://zoom.us https://*.zoom.us wss://*.zoom.us;
```